**Custom screenshot and click tools were not covered by Claude's classifiers**

A developer who defined their own screenshot and click tools, rather than using `computer_20251124`, Claude's official computer use tool type, got no built-in prompt injection classifiers on those requests as of May 13, 2026. Anthropic stated this in "Best practices for computer and browser use with Claude" and said extending coverage to custom computer and browser use setups was something it was exploring. Developers interested in that coverage were pointed to the Prompt Injection Classifiers Interest Form.